Half of a Ruby carpool-matching app sends chat turns to Claude as simple key-and-value literals, and the other half builds proper message objects. A developer planning the SDK upgrade asks which half needs attention.

Only the object-building half does. Messages written as hashes are unchanged in Ruby SDK v2, which uses Claude API version `2026-10-21`. What changed is `Anthropic::MessageParam`, now a union of three classes, one per role: `Anthropic::UserMessageParam`, `Anthropic::AssistantMessageParam`, and `Anthropic::SystemMessageParam`. On the beta side, `Anthropic::Beta::BetaMessageParam` is likewise a union of its three classes.

```ruby
Anthropic::MessageParam.new(role: :user, content: "Hello, Claude")
```

This call still works and yields an instance of the class for the user role. The review should cover code that builds such instances and code that inspects them, such as `is_a?` checks and `message[:role]` lookups.